Marco writes training quizzes with Claude Code and puts both the course notes and last year's superseded answer sheets on his MCP server as resources, which are read-only data such as documents. He wants Claude to ignore the old sheets and assumes it will, as long as he never attaches them.

That assumption is wrong for Claude Code. It has built-in tools for listing and reading MCP resources, so Claude can find and read resources itself. Attaching a resource, by typing `@` and picking it, is how a person makes sure Claude has that resource; it doesn't limit Claude to the attached ones.

Anything Claude shouldn't read should not be put in a resource. Marco removes the old answer sheets from the server's resources, and he attaches the course notes with `@` whenever a task depends on them.